`individual-recording-change` fires in the Zoom Video SDK for Web for individual recording consent. According to the events reference in the partner-built Zoom plugin for Claude, its `state` field is either a `RecordingStatus` (`Recording`, `Paused` or `Stopped`) or one of the strings `'Ask'`, `'Accept'` and `'Decline'`. The payload also has a numeric `userId`, which is optional.

```typescript
client.on('individual-recording-change', (payload: {
  state: RecordingStatus | 'Ask' | 'Accept' | 'Decline';
  userId?: number;
}) => {});
```